The logs of a public library's reading-suggestion service show one unhelpful line: HTTP `401`, type `authentication_error`, message `Authentication failed`. Okta issued the token without complaint, so the developer starts adding debug output in the hope of pulling more detail from the response.

The response will not explain itself. In Workload Identity Federation, where an identity provider's JWT is exchanged with Anthropic for a short-lived access token, this failure is opaque. The deny reason appears elsewhere: on the authentication history page in the Claude Console, at `platform.claude.com/keys/workload-identity?tab=history`.

The developer should open that page and read the deny reason before changing any settings. On the Okta side, the most common cause is an `issuer_url` mismatch, such as a URL that lacks the `/oauth2/<auth-server-id>` path of a custom authorization server.